**Beginner on Azure here. Could someone spell out which Claude models can continue a cut-off response? I was hoping for Fable.**

On Microsoft Foundry (hosted on Azure), no Claude Fable model is listed, and no Claude Mythos model either. The feature is Resumable Messages, in beta on the Messages API: a long turn pauses, returns a resumption token and continues in a later request. Azure-hosted Foundry lists seven models for it:

- Claude Opus 5.5, Claude Opus 5 and Claude Opus 4.8
- Claude Sonnet 5.6, Claude Sonnet 5.5 and Claude Sonnet 5
- Claude Haiku 5.5

Microsoft Foundry (hosted on Anthropic) has a longer list that includes Fable and Mythos models, so confirm which hosting you use.